Claude for nonprofits is not limited to its nonprofit-specific connectors, Benevity, Blackbaud and Candid. Additional connectors include Microsoft 365, Gmail, Google Drive, Asana, Slack and HubSpot. A connector links Claude to an outside platform, and every available one can be browsed in the connector directory.